**List Service Account Workspace Members (Claude API)**

List Service Account Workspace Members is the Claude API endpoint that lists the service accounts belonging to a workspace. It uses the GET method, with the workspace identified in the path:

```
GET /v1/organizations/workspaces/{workspace_id}/service_accounts
```

Authorization for this call must be an OAuth access token carrying the `org:admin` scope. An Admin API key is not accepted by the endpoint.